**Citations, search results and token counting: any retention caveats?**

*Just starting out! I'd like to count tokens first, pass in search results, and have Claude cite them. Does the separate counting endpoint, or anything else there, have different data rules?*

None of the three carries a qualification. On the Claude API, citations (`/v1/messages`), search results (the `search_results` source in `/v1/messages`), and token counting (`/v1/messages/count_tokens`, which counts tokens before you send a request) are each fully eligible for HIPAA readiness and for zero data retention, under both Legacy ZDR and Enterprise Frontier Safeguards ZDR (EFS ZDR, beta).

General conditions still hold. Legacy ZDR covers a Covered Model (otherwise 30-day retention) only if your organization qualifies, and EFS ZDR ratings apply to `api.anthropic.com` only.